Someone beginning a new Convex application needs a command to scaffold it, a recommendation on which template to use, and the steps to finish setup. Claude can fetch all three from official Convex guidance through the Convex connector in the Claude marketplace. The tool that returns them is named `start_convex_app`, and it supplies this material without executing the command.